A controller at a manufacturing company is uneasy about letting an AI edit the forecast workbook his team depends on. He wants to see what it intends to change before a single cell is altered.

Shortcut, the AI-powered spreadsheet tool from Fundamental Research Labs, puts a step ahead of execution for planning. Anthropic's case study on Shortcut's use of Opus 4.6 explains the sequence. Before executing changes, the system enters planning mode, in which Claude reviews the workbook, identifies issues, and asks clarifying questions. Once the plan is approved, Shortcut hands execution to a fresh Claude agent. That handoff keeps the execution context clean and focused. For the controller, the order is review and questions first, then approval of the plan, and then the changes.